**Keeping allowed hostnames out of private-use address space in srt**

An intranet hostname is a legitimate thing to allow, so Anthropic Sandbox Runtime (srt) lets allowed names resolve into private-use ranges by default. A configuration that must prevent this supplies the ranges itself, for example `["10.0.0.0/8", "172.16.0.0/12", "192.168.0.0/16", "100.64.0.0/10", "fc00::/7"]`. The values are unbracketed IPv4 or IPv6 addresses or CIDR ranges, matched on any port, and they go in the setting `network.deniedResolvedAddresses`.